The separate key-removal job in Claude Managed Agents (beta, header `managed-agents-2026-04-01`) comes after Claude API calls have been migrated out of a `limited` cloud sandbox. It applies to two sets of keys. One set belongs to the session's organization, which is the organization that runs the session. The other belongs to trusted organizations, the outside organizations whose API keys and access tokens an admin has allowed in the sandboxes. Each set gets identical handling: any Claude API call that still uses one of its keys moves out of the sandbox, and the key is then removed.